Building a recipe app in Ruby, a developer wants to see what the pantry-lookup function returned on each turn before Claude reads it. They search for a method that hands back those outputs and find none.

The tool runner in the Claude API's Ruby SDK, a beta helper that executes tools when Claude calls them, has no hook that returns tool results. The results are still reachable through the conversation history. By the time `runner.next_message` returns, the runner has already run that turn's tools and appended their results as the last entry in `runner.params[:messages]`, a message with the user role.

```ruby
message = runner.next_message
tool_results = runner.params[:messages].last
```

Here `runner` comes from `client.beta.messages.tool_runner(...)`. Claude has not yet received these results, because they go out with the next request, so the check belongs right after `next_message`.